Someone building a game in RPG Maker MV or MZ who wants Claude to explain the project and hunt for its bugs can add a read-only plugin from the Claude marketplace. Its scope takes in events, switches, items, maps and plugins, and Claude describes them using the editor's own vocabulary. That plugin, made by oasis-b, is called RPG Maker Helper.